On her first day, a new hire named Aiko gets a message from the platform team with the address of the company's LLM gateway, the service that relays model requests to the provider. She has Claude Code installed and doesn't know where that address goes.

It goes in the `ANTHROPIC_BASE_URL` variable, which tells Claude Code to send its requests to the gateway. She can set it in her shell or in a settings file. An administrator can also distribute it through a managed settings file, in which case she doesn't set it herself.

`ANTHROPIC_BASE_URL` controls the route only. If Aiko has a saved claude.ai login and configures neither a gateway credential nor company sign-in, that login stays the active credential, with its usage limits and billing. For requests to carry a gateway credential, a gateway credential variable or `apiKeyHelper` has to be active.